**From test runner to production: where settings live**

Settings under test in a measured latency search on a Claude API workload stay in the test runner or behind a flag for the length of the search. Once the user has chosen a result, its changes are delivered as uncommitted edits, one change at a time, or as a patch file per change where the user is away. A commit happens only on the user's word. After cutover, the production timing logs are checked at the percentile that was chosen for the search.